Asked to reduce Claude API spend on an email-drafting tool, a developer opens the editor and starts on the first idea that comes to mind. He has five others on a sticky note and no sense of which matters most.

The better order is to size first and edit afterwards. Each idea is a cost lever, such as prompt caching or batch processing. Before touching code, he works out a savings ceiling (the most it could save) for every lever that applies, so the shortlist can be ordered.

How he quotes each ceiling depends on his data, because an estimate and a measurement must not look the same in the report. Usage and cost reports support a dollar range labeled `measured`. App-side `usage` logs, or just a reported bill total, support a percentage of the current bill. A pure code read supports only relative buckets or an order-of-magnitude band.